**Letting Claude run code or search the web without running the tool yourself**

Suppose an agent built on the Messages API needs Claude to run code or to look something up on the web. The developer doesn't have to build and operate a tool for either job, because Anthropic supplies one for each and runs it on its own side. For running code, the tool is called code execution. For searching, the tool is called web search.